`browser_state` is subject to limits that the Claude API enforces when your application reports tabs for the browser use tool (`browser_toolset_20260801`):

- At most 100 tabs and 200 state changes per block.
- At most 4,096 characters for each `tab_id`, `title`, and `url`.
- A non-empty `tab_id`.
- No control characters (newlines included) and no Unicode line or paragraph separators in those three values.

Treat the length and character limits as a minimum. They are not a defense against prompt injection through page-supplied titles and URLs.